Any single layer can fail: that is the assumption Anthropic begins with when an agent gets real access. The reason is that overreach, hijacking and misuse all have to be planned for, and human approval alone won't catch all of them. Anthropic describes this approach in "How Anthropic secures its agents."